**Decision guide: matching a finance problem to a BlackLine capability**

BlackLine Systems is a finance and accounting platform powered by Claude. The cases below match common problems to capabilities claimed in its Claude Marketplace listing.

**If financial information is scattered across many systems,** the relevant capability is "Unify financial data." BlackLine is described as linking that information across ERPs (enterprise resource planning systems), applications and other systems. The intended result is one consistent foundation on which AI-powered financial operations can run.

**If finalizing the books takes too much manual work,** the match is "Accelerate the financial close." The listing says that BlackLine automates reconciliations, transaction matching and consolidation, along with other record-to-report activities, the steps that lead from recorded transactions to financial reports. It gives three goals: cutting manual effort, clearing exceptions sooner and making financial results more accurate.

**If customer payments arrive slowly,** "Optimize invoice-to-cash operations" is the capability to examine. It covers four areas that BlackLine says it streamlines: collections, cash application (matching incoming payments to invoices), credit and risk management, and dispute resolution. The aims are stronger working capital, faster cash flow and lower days sales outstanding, a measure of how long sales take to be collected.

**If one of these fits and purchasing is the next question,** BlackLine Systems is sold through the Claude Marketplace. A company with an existing Anthropic commitment can apply that commitment to the purchase, and the listing directs buyers to contact the team about the right path for their organization.